**Q: I'm new to the Claude Security plugin and keep seeing "leads", "candidates" and "findings". Aren't those all just bugs? What's the difference?**

They are three steps that a possible flaw passes through during a Claude Security scan.

1. A **lead** is a place in the code that a researcher agent reports.
2. A **candidate** is a possible flaw that two or three verifier agents vote on in the scan's Panel stage.
3. A **finding** is one that the verifiers confirm and the report lists.

Only the last step means the flaw was confirmed and written into the report. In the full-screen view started with `claude-security --tui`, findings show when the scan ends.